Mapping an account's buying committee, with candidates proposed where there are gaps, and locating companies in Prospector when they are not yet in Common Room are jobs for the `account-research` skill of the Common Room plugin for Claude. The skill can give a complete overview, answer a question about a specific field, respond honestly when data is sparse, or pair MCP data with LLM reasoning. Recent news comes from web search, and queries default to the user's "My Segments" automatically.